A prompt audit checks prompts against the Claude model currently in use. Anthropic tested it on two model upgrades, and it saved 14% on both. Quality did not drop, one upgrade showed a gain, and runs were faster because they took fewer tool rounds. Asking for shorter answers is a separate lever: 39% fewer output tokens made cost about 13% lower, with faster responses and no quality loss.